**Which graders stop counting when a plugin is compared with no plugin**

When `claude plugin eval` in Claude Code runs a case both with and without the plugin, several kinds of grader are left out of the score, unless they are the only graders the case has, in which event normal scoring applies so that something remains to be scored. Skill-invocation checks are one kind: `tool_used` with `tool: Skill`. Checks on mocked MCP server calls are another, namely `regex` with `target: mock_calls` and `llm` with `focus: mock_calls`, when the plugin declares each mocked server in the case. To exclude any other grader by hand, mark it `arm: with-only`.